**Looking for the dial in a C# project**

A developer is writing a .NET service that drafts maintenance schedules for a bus fleet. She has been adding lines like "think harder" and "don't overthink" to her prompt to steer how much reasoning Claude Opus 5.6 does, and she wants a proper setting.

That setting is effort, the main control for how much Claude Opus 5.6 thinks. In the Claude API request it is `output_config.effort`. The SDK spelling depends on the language:

| Language | Name |
| --- | --- |
| C#, Go | `OutputConfig.Effort` |
| Java, PHP | `outputConfig.effort` |

Her C# code therefore sets `OutputConfig.Effort`. The default is `medium`, which is also the recommended starting point:

```json
{"output_config": {"effort": "medium"}}
```

From there she should try several levels, including `low`, on real scheduling jobs and compare quality, tokens, and cost per task.